**Getting taken out of a business contact database**

A purchasing officer at a hotel group learns that a salesperson found his work details through a data provider. He would like his details removed and wants to know whom to tell.

The provider is Leadfeeder, which offers a connector for Claude and supplies business contact data from a B2B database that it says is built from publicly available sources. Leadfeeder states that individuals have three options regarding this personal data: they can request removal, object to processing, or opt out. There are two routes for doing so. One is the page at https://privacycockpit.leadfeeder.com/, and the other is a message to privacy@leadfeeder.com. The purchasing officer can take either. For background before writing, Leadfeeder points to its Privacy Center at https://www.leadfeeder.com/privacy/privacy-center/.